**Reading the deleted limit's ID after a spend limit deletion**

Code that needs the ID of a spend limit it just deleted through the Claude API finds that value in two response fields, which always match. The one to read is `spend_limit_id`. The other, `id`, is marked deprecated in the response of Delete Spend Limit, the beta organization endpoint called as `DELETE /v1/organizations/spend_limits/{spend_limit_id}`, so a client that parses `id` should move to `spend_limit_id`.